# Code Review: A Ruby Model for Sorting Support Tickets

This review covers a class meant for structured outputs, the Claude API feature that keeps a response within a JSON schema, using the Anthropic Ruby SDK. The author wants a ticket's priority, an order reference and a note.

Submitted version:

```ruby
class Ticket < Anthropic::BaseModel
  required :priority, String
  required :order_ref, String
  optional :note, String
end
```

**What is already right.** The class inherits from `Anthropic::BaseModel`, and every field is introduced by `required` or `optional` followed by a name and a type. That is how the Ruby SDK expects a structured output model to look.

**Comment 1: restrict `priority`.** The team recognizes three priorities, yet `String` allows any text. `Anthropic::EnumOf[...]` defines an enum field limited to the values you list.

**Comment 2: let `order_ref` take two types.** The author mentioned that some references are text codes and others are structured records with a store name and a code. `Anthropic::UnionOf[T1, T2]` expresses a choice between types, and the SDK translates it to `anyOf` in JSON Schema.

**Comment 3: describe `note`.** The name alone is vague. Adding `doc:` puts a description on the field so the schema is more informative.

Revised version:

```ruby
class StoreRef < Anthropic::BaseModel
  required :store, String
  required :code, String
end

class Ticket < Anthropic::BaseModel
  required :priority, Anthropic::EnumOf[:low, :normal, :urgent]
  required :order_ref, Anthropic::UnionOf[String, StoreRef]
  optional :note, String, doc: "what should the support agent know first?"
end
```